**If a pull request changes files that none of our Claude Approvals rules cover, does the required check block the merge?**

Normally it doesn't. A rule covers a file when it matches the file, is in `enforce` mode, and has a `verdict`. Under an enforced policy, two situations differ.

When only some changed files are uncovered, Claude Approvals sets requirements for the covered files alone. It can still require one person for a protected file, which is a file that controls how pull requests are reviewed.

When no changed file is covered, normally no check appears. If GitHub requires the check on the default branch, it normally ends neutral with the title **Nothing ran, not blocking: no file is covered**. GitHub counts neutral as passing, so the required check won't stop that pull request.